The office manager of an architecture firm runs a chatty general channel in Slack, and Claude keeps answering remarks meant for coworkers. He has been typing "not you, Claude" several times a day.

In Claude Tag, each channel has a **How Claude participates** setting, and its default, **Respond automatically**, lets Claude reply to messages it judges warrant a reply. Switching it to **Only when @-mentioned** quiets the channel. He can ask from Slack:

```text
@Claude only respond in this channel when someone @-mentions you directly.
```

Claude confirms the change, which applies channel-wide and not only to him.

Threads that Claude already joined keep forwarding replies, so Claude can still speak up there. He has to quiet those individually by posting `@Claude only respond when I @-mention you` inside each thread.